Late on a Friday, Gareth, a systems administrator at an engineering firm on Claude Enterprise, needs to remove one obsolete add-on. He has a terminal open and no wish to write a program for a single action.

One curl command to the Plugins API's Delete Plugin endpoint does it:

```bash
curl https://api.anthropic.com/v1/organizations/plugins/$PLUGIN_ID \
    -X DELETE \
    -H 'anthropic-version: 2026-10-21' \
    -H "Authorization: Bearer $ANTHROPIC_API_KEY"
```

He sets `PLUGIN_ID` to the Plugin's ID, which starts with `plugin_`, and sets `ANTHROPIC_API_KEY` to an Admin API key with the `write:plugins` scope. The `anthropic-version` header is needed because the command omits the optional `anthropic-beta: ce-plugins-2026-09-01` header. The Plugin must be in a `manual` marketplace; one synchronized from a repository returns 400. Success is HTTP 200 with `type` set to `plugin_deleted`, and the Plugin and all its versions are then permanently gone.